After a repository is renamed, its old URL may redirect to the new one, and a self-hosted Claude Managed Agents server refuses to follow that redirect. A URL with extra levels fails for a different reason: only one owner and one repository name are allowed, so GitLab subgroups are ruled out. Among the server's limits on Git repositories there are also two protocol gaps, as neither SSH nor Git LFS is supported.